The optional `hello-mcp` sample gives Anthropic's MCP tunnel Helm chart (Claude Platform, research preview) an upstream to test against. These commands create the namespace, then a ConfigMap, a one-replica Deployment and a Service on port 9000:

```bash
kubectl create namespace mcp-tunnel --dry-run=client -o yaml | kubectl apply -f -
kubectl -n mcp-tunnel apply -f - <<'EOF'
apiVersion: v1
kind: ConfigMap
metadata:
  name: hello-mcp-src
data:
  hello_server.py: |
    from mcp.server import MCPServer

    mcp = MCPServer("hello-server")


    @mcp.tool()
    def hello(name: str = "world") -> str:
        """Say hello to someone."""
        return f"Hello, {name}!"


    if __name__ == "__main__":
        mcp.run(transport="streamable-http", host="0.0.0.0", port=9000, stateless_http=True)
---
apiVersion: apps/v1
kind: Deployment
metadata:
  name: hello-mcp
spec:
  replicas: 1
  selector:
    matchLabels: { app: hello-mcp }
  template:
    metadata:
      labels: { app: hello-mcp }
    spec:
      containers:
        - name: hello-mcp
          image: python:3.13-slim
          command: ["sh", "-c", "pip install --quiet mcp && python /app/hello_server.py"]
          volumeMounts:
            - { name: src, mountPath: /app }
          ports:
            - { containerPort: 9000 }
      volumes:
        - name: src
          configMap: { name: hello-mcp-src }
---
apiVersion: v1
kind: Service
metadata:
  name: hello-mcp
spec:
  selector: { app: hello-mcp }
  ports:
    - { port: 9000, targetPort: 9000 }
EOF
```

Afterwards, set `gateway.config.routes` in `values.yaml` to `echo: http://hello-mcp:9000`.